Some business owners want their growth report in Notion, Canva, a DOCX or a markdown file instead of an HTML page. A Notion page goes to a named destination via the connector and never overwrites. A Canva Doc is a fresh, date-named design on every run, with lists in place of tables. When the Notion or Canva connection is missing, the owner gets the HTML visual artifact together with an explanation that the missing connection is the reason. Anthropic's Small Business plugin sets out these rules for Claude in its growth-pulse skill.